**Lab: print all three identifying headers with the Anthropic Python SDK**

In this lab you send one Messages API request and inspect the headers that identify it. Before starting, set `ANTHROPIC_API_KEY` to a key scoped to a single workspace. An Admin API key is the wrong credential here.

**Step 1. Send the request.** Inserting `with_raw_response` before `create` gives you an object with a `headers` attribute.

```python
import anthropic

client = anthropic.Anthropic()

response = client.messages.with_raw_response.create(
    model="claude-opus-5-6",
    max_tokens=1024,
    messages=[{"role": "user", "content": "Hello, Claude"}],
)
for name in ("request-id", "anthropic-organization-id", "anthropic-workspace-id"):
    print(name, response.headers.get(name))
```

**Step 2. Compare the output.** A successful response carries all three, with values shaped like `req_018EeWyXxfu5pfWkrYcMdjWG`, `0d0e7a3b-52f1-4c7e-9a51-3f6f2f7c1b9e` and `wrkspc_01JwQvzr7rXLA5AGx3HKfFUJ`. The third identifies the workspace, the part of your organization in which the request ran.

**Step 3. Cross-reference the workspace ID.** Two fields elsewhere on Claude Platform hold the same kind of value. Rows from the Usage and Cost Analytics API have `workspace_id`. Developer API keys in the Admin API have `scope`, which contains the ID of the workspace that the key is scoped to. For the default workspace, both fields carry that workspace's own ID, so the comparison works there too.

**Step 4. Go beyond Messages.** The same accessors read `anthropic-workspace-id` from other Claude API endpoints, the Claude Managed Agents APIs among them. Reading it from the response that creates a session records which workspace that session belongs to.